A provider relations representative at a health plan is about to call three clinics: one whose request was approved, one denied, and one held for more records. He wants the right details for each call in front of him.

The final summary in the Decision & Notification subskill of the Prior Authorization Review Skill, from Anthropic's anthropics/healthcare repository, varies by outcome. For an approval, Claude is told to show the authorization number, valid dates, approved services, any limitations and a brief rationale. For a denial, the summary shows specific denial reasons with policy references and appeal rights information. For a pending decision, it shows the response deadline and the required documentation list.

Every version also lists the request ID, member name and date of birth, and service description. The payer remains fully responsible for each final authorization decision that he relays.